The `dpa-review` skill in the privacy-legal plugin of Anthropic's claude-for-legal repository covers vendor Data Processing Agreements that contain no international transfer mechanism. It tells Claude to research the currently operative transfer mechanism for the corridor in question. That research covers the origin and destination jurisdictions, the applicable regime, any adequacy decision and any supplementary measures. Claude is also told to cite primary sources and verify that they are current. The check is part of the review run when the user's company is the controller.